The verified-domain rule in the Compliance API Activity Feed limits recording of account-level activities, those with a `null` `organization_id` that belong to a member's account, to members on domains the parent organization has verified. Until about 17:00 UTC on November 13, 2026, the feed could also record them for members on other domains. Whatever was recorded for those members in that earlier period stays in the feed.